The Claude Fable 5.1 batching loop grows `messages` by three entries in each iteration that uses tools. First comes the assistant turn as returned, next a user turn holding nothing except tool results, and last a turn-scoped system message (beta header `mid-conversation-system-clear-at-2026-08-21`). In Python:

```python
BATCH_NUDGE = (
    "First privately list what you need next; then request every item "
    "that doesn't depend on another's result in this one response."
)

messages.append({"role": "assistant", "content": response.content})
messages.append({"role": "user", "content": tool_results})
messages.append(
    {"role": "system", "content": BATCH_NUDGE, "clear_at": "next_user_message"}
)
```

The Claude API clears that system entry once a later user message exists.